**Q: New to Claude Code. How many approval modes are there, and can I pick the one my sessions start in?**

Claude Code has six permission modes, and each one controls how tool calls get approved: `default`, `acceptEdits`, `plan`, `auto`, `dontAsk`, and `bypassPermissions`. A tool call is an action Claude takes, such as editing a file, running a shell command, or fetching a web page. `default` prompts you before most edits, shell commands, and network requests. At the other end, `bypassPermissions` skips permission prompts apart from the actions that no mode auto-approves, and it belongs only in isolated environments like containers or VMs.

To change the mode that new sessions use by default, set `defaultMode` in one of your Claude Code settings files.